**`dangerouslyDisableSandbox: true` for rewritten commands in Claude Code**

`dangerouslyDisableSandbox: true` is what an approver can add when it rewrites a command in Claude Code, Anthropic's agentic coding tool. The approver here is a permission hook or an SDK host that changes a command while approving it. Since version 2.1.326, such a rewritten command stays in the sandbox if the original was checked as sandboxed.

```
dangerouslyDisableSandbox: true
```

Release 2.1.326 also changed `claude mcp serve` to ignore the `sandbox.excludedCommands` setting.